A Rails developer named Tomasz has begun hand-writing code that reads JSON-RPC messages from standard input, hoping to let an AI assistant call a function he wrote. Two evenings in, he wonders whether a library already covers this.

One does. The `mcp` gem is the Model Context Protocol (MCP) SDK for Ruby. It supplies classes for implementing an MCP server and for the stdio transport, in which the server communicates over standard input and output. Tomasz adds it to his project with Bundler:

```bash
bundle add mcp
```

Then he loads it at the top of his server file:

```ruby
require "mcp"
```

The Ruby weather server in the MCP tutorial (docs version 2026-07-28) loads the gem this way, and it requires Ruby 3.4 or higher with SDK version 1.6.0 or higher.